**`find` for a described element, `read_page` for the layout**

`find` and `read_page` answer different questions in the browser use tool (`browser_toolset_20260801`) on the Claude API. `find` takes a natural-language `query` and returns the elements that match it:

```json
{ "query": "search field" }
```

`read_page` returns the page's accessibility tree as text, showing how the page is structured. In both outputs every element carries a reference tag such as `[ref_2]`, so the results share one format.